**Metadata limits on a memory store (Claude API beta)**

The `metadata` parameter of the Claude API's beta Update a Memory Store endpoint (`POST /v1/memory_stores/{memory_store_id}`) is subject to three limits. Once the change has been applied, the store's metadata can hold at most 16 key-value pairs. Each key is 1 to 64 characters long, and each value is at most 512 characters. The pair count is measured on the store's resulting metadata, which includes existing keys that the request left out.